The alternative Haiku coding prompt for the Claude API's beta advisor tool has a measured downside. It pushes a Claude Haiku 4.5 executor, the model doing the task, to consult the stronger advisor model more readily. On an internal browse-comprehension benchmark (n = 1,266), a close variant of this system prompt block cost roughly 4 percentage points of accuracy compared with the tool's built-in default guidance.